Getting the Zacks Rank, estimates, fundamentals and market news into Claude, ChatGPT, Cursor or another agent compatible with the Model Context Protocol (MCP) is the job of an MCP server carrying Zacks Investment Research data. The Claude marketplace listing for the Zacks Data plugin names that server Zacks Connect AI and says it plugs this information straight into those agents.